The Popcorn Assistant, part of the Popcorn phone plugin for Claude, does more than place outgoing calls. According to Popcorn's Claude marketplace listing, it also screens spam and takes messages. The listing adds that the user can then ask Claude what a caller said, have it find a detail in a transcript, or use it to catch up on follow-ups from the week.